Terraform 1.11 is the earliest version that can set an argument whose value stays out of both Terraform state and plan output. Keeping no copy has a consequence: Terraform cannot detect that the value was edited. To get a new value sent, the companion argument ending in `_wo_version` has to change as well. The Anthropic Terraform provider calls these write-only arguments, and the pair `headers_wo` and `headers_wo_version` on the `anthropic_beta_telemetry_destination` resource is one instance.